**I called the Compliance API's remote sessions list expecting to see what was said in each Cowork session, but there's no conversation text anywhere. Did I miss a parameter?**

No parameter is missing. The List remote sessions endpoint, `GET /v1/compliance/apps/sessions/remote`, returns session metadata only. Each entry describes a remote session (a Cowork session running in an Anthropic-managed cloud environment) with fields such as `id`, `created_at`, `organization_uuid` and `product_surface`, and it never includes the transcript. To read the conversation, retrieve that session's transcript from the messages endpoint. The work therefore takes two steps: use the list to find the sessions that interest you, then fetch each transcript separately.